**New to Anthropic's `ant` CLI. If I log out, do I lose my setup? And how would I wipe everything if I wanted a clean start?**

A plain logout keeps your setup. The CLI stores each sign-in under a profile, and `ant auth logout` removes the stored credentials of the active profile only. That profile still has its organization and workspace afterward.

For the clean start, add `--all`. It revokes the tokens on the server and removes all profiles and credentials, including the organization and workspace settings.

```bash
# Active profile's credentials only; organization and workspace stay:
ant auth logout

# Every profile, credential and setting:
ant auth logout --all
```